**`tasks/list` pagination in MCP SEP-1686**

`tasks/list` is the request that returns a list of tasks in SEP-1686 (Tasks), a Model Context Protocol proposal created 2025-10-20. Its only parameter is an optional string, shown here in TypeScript notation:

```typescript
{
  cursor?: string; // Optional cursor for pagination
}
```

The receiver, meaning the party that handles task-augmented requests, SHOULD paginate with cursors to limit how many tasks one response carries. When more tasks remain, it MUST include `nextCursor` in the response. SEP-1686 is preserved as a historical record of the experimental tasks feature in the `2025-11-25` specification, and later protocol changes are not reflected in it.